An analyst who needs to get up to speed on a name, or who wants a first take drafted, can ask Claude to do either. More broadly, investment teams can put questions to the firm's research, data, and documents and receive cited answers. The product in which this happens, according to Chapter 16 of Anthropic's guide "The AI investment firm," is Claude Enterprise.